**A reviewer flagged my Python PR: "this goes through Google Cloud, so use `AnthropicVertex` and stay inside Vertex's feature limits." We're on Claude Models on Google Cloud (Anthropic managed). Are they right?**

They're thinking of a different offering. Vertex AI is operated by Google and has its own endpoints, request format and feature set, with `AnthropicVertex` as its client. The Anthropic managed platform is the Claude API, operated by Anthropic and reached through a Google Cloud project. Its Python client, currently in beta, is this one:

```python
from anthropic import AnthropicGoogleCloud

client = AnthropicGoogleCloud()
```

Write against the Claude API's behavior, and don't apply Vertex AI's limits. The platform does have documented differences of its own: API keys don't exist, MCP tunnels are unavailable, and most of the Admin API is missing. Check per-feature availability before depending on a feature.